`Anthropic::BetaFallbackState` is the per-conversation object that goes with `Anthropic::BetaRefusalFallbackMiddleware`, the beta Ruby SDK middleware that retries refused requests on providers without server-side fallback support. Build one instance with `.new` for each conversation. Every `client.beta.messages` call in that conversation passes it as `request_options: {fallback_state: state}`. In the example, `provider_model_id` is the provider's ID for the requested model.

```ruby
state = Anthropic::BetaFallbackState.new

client.beta.messages.create(
  model: provider_model_id,
  max_tokens: 16000,
  messages: messages,
  request_options: {fallback_state: state}
)
```